**I maintain two repos that often change together. Can one Claude Desktop link start Claude Code in both directories?**

Not at present. The `claude://code/new` deep link, which opens Claude Code in Claude Desktop, currently applies only the first `folder` value, so a second one has no effect. The optional `folder` parameter sets the session's working directory, and it takes an absolute path that is URL-encoded:

```
claude://code/new?folder=%2FUsers%2Fme%2Frepo
```

That link proposes `/Users/me/repo` as the working directory. Claude Desktop asks the user to confirm the folder before using it. Repeating `folder` to attach several folders is supported by a different link, `claude://cowork/new`, which starts a Claude Cowork session.